A data journalist has kept Claude Sonnet 4.6 selected for months out of habit. His newsroom's server recently began offering skills, and a colleague's session picks them up while his does not.

The model he chose is one reason it would fail. Skills over MCP, the beta feature Anthropic announced on November 24, 2026, lets an MCP server deliver skills alongside its tools. It doesn't work with Claude Opus 4.7, Claude Sonnet 4.6, or older models. Moving from Claude Sonnet 4.6 to Claude Opus 4.7 would not fix the problem, because that model is excluded as well, along with older ones. Anthropic lists one more limit in the same statement: Skills over MCP doesn't work in HIPAA sessions.